**Q: Has anyone at League commented on Claude Fable 5?**

Jordan Christensen, League's SVP of Data and AI Engineering, did so in Anthropic's case study on the healthcare company. Speaking of Claude Fable 5, he said: "I went into Fable the day it came out and started using it, and I was unlocked even further." He added that "Anthropic keeps delivering and keeps opening up these new things" and that it "was really changing the way that I was working." The case study offers his remarks as support for League's earlier decision to skip a formal tool evaluation and commit to Claude.